**Review notes: why the workspace inventory came up one short**

An operations team keeps an inventory of the workspaces in its Claude Platform organization. Workspaces, which divide API usage by project or team, are organization-level objects, so the inventory script calls the Admin API through the Anthropic Python SDK.

```python
import anthropic

client = anthropic.Anthropic()

for workspace in client.organization.workspaces.list(limit=10, include_archived=False):
    print(f"{workspace.id}: {workspace.name}")
```

**First finding: the credential.** The script originally ran with a production service's key, which was scoped to one workspace. Keys with single-workspace scope, workspace keys included, don't work on these endpoints. The accepted choices are a Console Admin API key, an access token carrying the `org:admin` scope, or a personal or service account key scoped to the organization. That last kind has only the permissions of the user or service account behind it. The team put a Console Admin API key in `ANTHROPIC_API_KEY`. An organization on Claude Platform on AWS or Claude Models on Google Cloud (Anthropic managed) would use that platform's base URL and credentials.

**Second finding: a false suspect.** One reviewer blamed `limit=10` for truncating the output. The script had printed 23 rows, which ruled that out. The argument sets how many workspaces come back per page, and the Python loop fetches later pages without extra code.

**Third finding: the missing row.** The Workspaces page in the Claude Console (`platform.claude.com/settings/workspaces`) showed one active workspace that the script never printed. It was the default workspace, which every organization has. The Console page lists it with the others and shows its `wrkspc_` identifier in the **ID** column. The List Workspaces endpoint omits it unless the request passes `include_default=true`.

**Action.** The inventory request now includes the `include_default=true` parameter so that its output covers the default workspace.